The frontend-design skill in Anthropic's claude-plugins-official repository states a single purpose for text in an interface: "Words appear in a design for one reason: to make it easier to understand and use." It classes words as design content, not decoration. Claude is accordingly told to bring the same intentionality and minimalism to copywriting that it would bring to spacing and color.